**MCP tunnels**

MCP tunnels connect Claude to MCP servers that run inside an organization's private network. MCP is an open standard, and an MCP server is the component that Claude connects to under that standard. A tunnel has Claude on one side and, on the other, an MCP server located within the private network. Anthropic previously documented MCP tunnels in the connectors area of the Claude apps docs, and that material has since moved to the Claude Platform docs.